The `shared` package of the Anthropic Go SDK defines the error response types `shared.ErrorResponse`, `shared.ErrorObjectUnion` and `shared.ErrorType`. Of these, `shared.ErrorType` is also a params type. The package further defines the nine error object types shown below. The `ErrorCode` type is an exception, because it belongs to the `anthropic` package and is written `anthropic.ErrorCode`.

```go
shared.APIErrorObject
shared.AuthenticationErrorObject
shared.BillingErrorObject
shared.GatewayTimeoutErrorObject
shared.InvalidRequestErrorObject
shared.NotFoundErrorObject
shared.OverloadedErrorObject
shared.PermissionErrorObject
shared.RateLimitErrorObject
```